# Design note: displaying answers from Claude's web search tool

**Context.** Our application calls the Claude API with the built-in web search tool, which our organization has enabled in the settings console. This note records how the interface presents a response.

**What arrives.** A response in which Claude searched the web contains five kinds of block: text blocks, where Claude explains what it is doing; `ServerToolUseBlock`, with the search query; `WebSearchToolResultBlock`, with the search results; `WebSearchResultBlock`, for each individual result; and citation blocks, which hold text that supports Claude's statements. These block types are designed for specific UI rendering, so we treat them differently instead of merging them.

**Layout.**

1. Web search results go at the top, as a list of sources.
2. Text blocks are rendered as regular content.
3. Citations appear inline with the text. Each shows the source domain, the page title, the URL and the quoted text.

For an exercise question, the screen could open with six nih.gov source cards, followed by an introduction paragraph that ends in an inline citation of ncbi.nlm.nih.gov.

**Reasoning.** A citation carries the specific passage that Claude relied on along with its source URL. Placing it inline makes clear which information came from which source, something the list at the top does not show by itself. Together, the list and the inline citations help users understand how Claude arrived at its answer, make the sources transparent, and build trust in the responses.